**Setting approval behavior per custom tool in Claude Managed Agents**

Two custom tools on the same Claude Managed Agents agent can have different approval behavior, because the setting belongs to the individual tool that your application runs. A tool with nothing set gets `always_allow`. The alternatives are `always_ask` and `auto`. To choose one, write it as the `type` of an object placed next to `input_schema` in the tool definition, under the key `permission_policy`:

```json
{
  "type": "custom",
  "name": "cancel_order",
  "description": "Cancel a customer's order.",
  "input_schema": {
    "type": "object",
    "properties": { "order_id": { "type": "string" } },
    "required": ["order_id"]
  },
  "permission_policy": { "type": "always_ask" }
}
```